Access Transparency, the record of each time someone at Anthropic views your data, turns on automatically when you use Enterprise Frontier Safeguards (EFS) or Enterprise Data Controls (in beta on Claude Platform). This holds on Claude Platform, Claude Models on Google Cloud (Anthropic managed) and Claude Platform on AWS, and you can't turn it off. Recording starts within 2 hours after it turns on.